**Q: My agent clears old tool results with context editing. Claude gets a heads-up before that happens, so it's safe on Claude Sonnet 5.6 too, correct?**

That was true for Claude 5.5 and earlier models, but Claude Sonnet 5.6 receives no warning before `clear_tool_uses_20250919`, the context editing strategy that removes old tool results, does its clearing. One consequence is that Claude Sonnet 5.6 might call tools again to fetch the results it lost. A second risk is invented data: Claude Sonnet 5.5 and Claude Sonnet 5.6 can both make up values that were cleared. When you migrate, verify that your agent retains the tool results it still needs.